**Is there just one investigation summary format in claude-for-legal's employment plugin? I assumed everyone gets the same write-up.**

No, there are three. The internal-investigation skill in the employment-legal plugin of Anthropic's claude-for-legal repository ties each summary type to a reader and a purpose:

- An **HR summary** supports HR's decision on disciplinary action.
- A **Leadership/Board summary** supports a governance decision.
- An **outside counsel briefing** hands the matter off for litigation or deeper review.

Their contents differ a good deal. HR gets facts, findings and a recommended action with no legal analysis, leadership gets exposure described only at a high level, and outside counsel gets full context including legal exposure analysis.